"I want to do impactful work in cell engineering" is an example of a research goal so broad that it paralyzes the person who holds it. Most failures in ideation, however, are attributed to the reverse habit of locking in system, method and application together from the start. Both diagnoses come from the Parameter Fixation Strategy, a reference in the scientific-problem-selection skill of Anthropic's Bio-Research plugin, which calls such project-defining choices parameters.